**Q: I'm a first-time protocol writer with a medical device. What should I have ready before running the clinical trial skill from anthropics/healthcare?**

For a device, Step 2 of the Clinical Trial Initialization Skill in Anthropic's clinical-trial-protocol skill has Claude ask for five items:

1. **Device Name**: the official or working name.
2. **Device Description**: a brief technical account, 2-3 sentences long, of what the device is and how it works.
3. **Intended Use**: the medical indication, condition or procedure it is meant for.
4. **Target Population**: who will use or benefit from it, such as patients, specific age groups or a disease stage.
5. **Special Considerations**: any unique features, novel technology or clinical concerns.